# Troubleshooting: git transport and SSH problems in runner hooks

These entries cover the `checkout` and `post-session` lifecycle hooks of a Claude Code self-hosted runner on v2.1.280 or later. Self-hosted environments, which run cloud sessions on your infrastructure, are in public beta on Team and Enterprise plans.

## `fatal: transport 'file' not allowed` or `fatal: transport 'git' not allowed`

**Cause.** The runner sets `GIT_ALLOW_PROTOCOL` to `https:http:ssh` for git in these hooks. A clone, fetch or push through a local path, a `file://` URL or a `git://` URL is refused.

**Check.** Find the `[runner:git] lifecycle hooks:` line that the runner prints at startup. It reports the allowed protocols, together with the hooks path, gpg programs and signing mode in effect.

**Fix.** Set `GIT_ALLOW_PROTOCOL` in the runner's environment, and the runner leaves your value alone. A hook containing the following line won't undo it, because the default of HTTPS, HTTP and SSH applies only when no non-empty list exists:

```bash
export GIT_ALLOW_PROTOCOL=${GIT_ALLOW_PROTOCOL:-https:http:ssh}
```

## The SSH command or password helper from `~/.gitconfig` has no effect

**Cause.** Git in these hooks disregards `core.sshCommand` and `core.askPass` from configuration files.

**Fix.** Put your SSH command in `GIT_SSH_COMMAND` and your credential prompt program in `GIT_ASKPASS`, both in the runner's environment. Keep credentials out of both values. Sessions inherit that environment, so the session's own git sees the same variables.

## Adding `git -c` in the hook didn't help

A `git -c` option beats any `GIT_CONFIG_KEY_n` pair, whether the runner supplied it or you did. It has no power over `GIT_ALLOW_PROTOCOL`, `GIT_SSH_COMMAND` or `GIT_ASKPASS`, because git consults those variables ahead of all configuration. Change them in the runner's environment.